**`enterprise_` and `workspace_` pairing codes**

The `enterprise_` and `workspace_` codes are the two Claude Tag pairing codes that Claude returns on a Slack Enterprise Grid, named for the text they begin with. A Slack Org Owner or Org Admin gets both by sending this, with no other text, in a channel of any workspace in the Grid:

```
@Claude connect
```

The `enterprise_` code pairs every workspace in the Grid that isn't already paired on its own. The `workspace_` code pairs only the workspace where the message was sent.